A test labeled `disputed` in the Model Context Protocol (MCP) conformance repository does not count for or against an SDK until the dispute is resolved. Pending or skipped tests and tests of experimental features are left out too, and legacy backward-compatibility tests count only if the SDK claims legacy support. What remains is the set of applicable required tests for the specification version the SDK targets, and that set is the basis of the conformance pass rate used in the MCP SDK tiers.